Picture a Claude API prompt for tagging invoices that includes a company history and repeats the same rule in two places. Cutting the history and the duplicate leaves less to process, and a shorter expected answer leaves less to generate, so the reply comes sooner. Cutting the definitions of the tags is riskier, since Claude does not know the use case and may miss what was meant. Removing excess while preserving clear instructions and high performance is prompt and output length optimization.